**Claude for Teachers is set up for FERPA, so I'm cleared to paste in student names and grades, right?**

Not automatically. Claude for Teachers does provide a FERPA-configured setting for processing student data, but that setting isn't permission. Your school's or district's policies determine whether identifiable student information may be used in Claude for Teachers and how. Anthropic doesn't make that decision.

This matters most on an individual teacher account. If your school or district hasn't authorized you to make that call, leave identifiable student information out of Claude for Teachers.